Two bug reports land on the same day for a beekeeping advice app built on the Claude API. In one, a tricky question about a failing hive got a reply with no reasoning attached. In the other, a simple question about jar sizes was cut off before the answer finished.

Both reports point to effort, the setting that is raised for more reasoning and lowered for less, but in opposite directions. The hive question needed more reasoning and came back without a thinking block, so the developer raises effort for requests like it. The jar question reached `max_tokens` on reasoning that it didn't need, so the developer lowers effort there. Had that reasoning been needed, the fix would be a larger `max_tokens`.

Raising effort carries no promise: no effort level guarantees a thinking block, so the app must still handle replies without one.